Priya sells commercial flooring and spends much of her morning drafting emails in Claude. Every few minutes she has to switch to another browser tab to check a customer's company record or see how long a deal has been open, and she wants those answers in the chat she already has open.

Her team keeps its customer relationship management (CRM) records in Nutshell, so the Nutshell CRM listing in the Claude marketplace fits her case. It connects Claude to her Nutshell CRM account. With that connection she can search leads, contacts and companies, pull sales reports and review deal timelines, all without leaving the chat.

To set it up, Priya opens claude.com/marketplace/plugins/nutshell-crm and selects "Add to Claude", which opens in a new tab. The connection is made to her own Nutshell account.